**Q: Where in the Claude API's organization rate limits response are the actual numbers? I was looking for a field named `requests_per_minute` on the entry.**

Limiter names appear as values, not as fields on the entry. Each entry returned by `GET /v1/organizations/rate_limits` has a `limits` array holding the limiter values for its group. Every object in that array has two fields. `type` is a string naming the limiter, for example `requests_per_minute` or `input_tokens_per_minute_cache_aware`. `value` is the number configured for that limiter. To read the requests-per-minute figure, go through `limits`, find the object whose `type` is `requests_per_minute`, and take its `value`. Those two limiter names are examples, and `type` is a plain string.